What a workflow is allowed to do should be written out in the workflow file every time, according to the guidance for running Claude in GitHub Actions. Stating it explicitly means listing entries under the `permissions` key, such as this one granting read access to repository contents:

```yaml
permissions:
  contents: read
```

The recommendation to always specify permissions this way is item 1 of the six best practices in the Claude Code Action FAQ, kept in the anthropics/claude-code-action repository.